Which fields belong in a reply for an action that never happened? A laundromat chain's developer wonders about this while Claude Opus 5.5 updates machine prices in a desktop admin panel. Her replies for completed clicks are full, but the ones for skipped steps are stripped down.

With the computer use toolset (`computer_toolset_20260801`) on the Claude API, the outcome of an action doesn't change the identifying fields. Each `tool_result`, the block that answers one of Claude's `tool_use` calls, carries three: `"type": "tool_result"`, the call's ID as `tool_use_id`, and `"toolset_name": "computer"`. Successful, failed and skipped actions all get them. In Python, she can build the three first and fill in the rest afterward:

```python
result: ToolResultBlockParam = {
    "type": "tool_result",
    "tool_use_id": block.id,
    "toolset_name": "computer",
}
```

Here `block` is the call being answered. She then adds `content`, plus `is_error` set to `True` for failures and skips.